**Checking my reading: if a Claude Tag Slack channel has no reply mode saved and I ask Terraform for inherited values, the reply mode's origin shows up as `default`?**

That's correct. In the `anthropic_beta_claude_tag_slack_channel` data source of the Anthropic Terraform provider, `sources.reply_mode` reports which settings level `reply_mode` (how Claude takes part in the channel) comes from. With `include_inherited=true` and no mode stored on the channel, it is `default`. When the channel does store a reply mode, `sources.reply_mode` names the channel. Reply mode is unusual among the settings in that only a channel stores one and no settings level passes one on to another.